A platform engineer named Wen wants her own scripts to run at particular moments in Claude Code: when a new session begins, when someone sends a prompt, and ahead of a conversation compaction. Her team's laptops run different versions, so she needs to know which release supports which moment.

Hooks are commands that Claude Code runs on named events, and three events arrived in July 2025:

- PreCompact came in version 1.0.48 (July 10, 2025).
- UserPromptSubmit came in version 1.0.54 (July 19, 2025), the same release that added the current working directory to hook inputs.
- SessionStart, for new session initialization, came in version 1.0.62 (July 28, 2025).

Of the three, SessionStart was the latest, so a machine needs 1.0.62 or newer for all of them. Wen can check each laptop with `claude --version`.